Whether a Messages API capability can be reached from Apple's Foundation Models framework comes down to one test: can Apple's provider protocol express it? If it can, a Swift app can use the capability with Claude. If the protocol has no way to represent it, the feature is unavailable on that path, even though the Claude API itself has it. This rule defines the scope of Claude for Foundation Models, the beta Swift package that makes Claude a server-side language model on iOS 27, macOS 27, visionOS 27 and watchOS 27 (all in beta).